**Briefing: the Perspectives collection on claude.com**

Perspectives is one of the resource collections on claude.com, found at claude.com/resources/perspectives. It brings together ideas and points of view about the direction AI is taking, and they come from builders and leaders who are thinking through what comes next.

Several of its articles feature a named executive talking about how their own company adopts and secures AI:

- **Salesforce.** Meir Amiel, Chief Trust and Infrastructure Officer, discusses why safeguards belong in architecture, how to protect more than two decades of customer trust, and which questions security leaders should ask before running frontier AI (Dec 18, 2026).
- **KPMG.** Todd Lohr, KPMG US Vice Chair and Head of Client Technology & Innovation, talks about adopting frontier AI while building safeguards at the same time, and what that means for a firm holding its clients' most sensitive data (Nov 23, 2026).
- **Uber.** Philip Martin, the company's CISO (chief information security officer), covers building an insider threat program for AI, the importance of monitoring and observability for AI agents, and how Uber's open-source tooling works alongside Enterprise Frontier Safeguards (Oct 13, 2026).
- **Asana.** Arnab Bose, Chief Product Officer, describes how Asana runs AI agents as teammates with scoped roles, shared memory, and work that everyone can see (Sep 29, 2026).

Each entry in the Perspectives listing shows a content type, a date, a title and a short summary. Some entries also carry a product tag: the KPMG piece is tagged Claude Enterprise, and the Asana piece is tagged Claude Platform.